`store.control_database_url` and `store.listen_database_url` are connection strings that a self-hosted Claude Managed Agents deployment may set alongside `store.database_url`. For an upgrade from 0.17.0 or earlier, whichever of them you have set must lead to the same database as `store.database_url`. When the strings reach different databases, the migration or the server fails. A deployment that sets neither of the two has nothing to change for this rule.